Three engineers at a contract-drafting startup split a launch checklist and plan to work on it in parallel over one afternoon: one takes the legal agreement, one takes cloud storage, and one takes the workspaces for client firms. The goal is to extend Anthropic's safeguards program to those firms.

What they are setting up is Enterprise Frontier Safeguards (EFS) offered to customers on Claude Platform, and the parallel plan is risky. Some settings can't be undone, so the order matters. The company first accepts the EFS terms, then checks that its organization has access, then connects its bucket, and then creates the workspaces that carry its customers' traffic. This organization setup is done once.

The sequence applies to Claude Platform. If the startup served its clients through Amazon Bedrock, it would follow Bedrock's separate procedure for offering EFS.